**Keeping engravings, labels and logos intact in QuickDesign edits**

To keep an engraved "925", a brand wordmark, a care label, a model number or billboard text in an edited image, the QuickDesign skill (anthropics/claude-plugins-community) says the prompt must spell out the exact text; "preserve branding" is too vague. A validator service looks for lost fine print, according to the skill, and a candidate that drops it gets a retry with a sharper prompt. The advice answers a weakness the skill calls routine: vanished engravings, illegibly smeared labels and logos swapped for similar-but-wrong glyphs in Nano Banana 2 (Gemini 2.5 Flash Image).